**Checklist: winding down a Claude Tag Bundle's GitHub access**

Use these steps when a project ends and its Bundle should stop granting repositories. They apply to the beta Claude Tag API (header `experimental-claude-tag-2026-10-21`), which only Claude Enterprise organizations can use.

1. **Send both lists, empty, to Update Bundle Repositories.** A list missing from the body stays as it is, a list of entries replaces the current one (order, letter case, and repeats are ignored), and an empty list or `null` clears it.

   ```json
   {
     "repositories": [],
     "read_only_repositories": []
   }
   ```

   Use your client's empty list: `[]string{}` in Go, `List.of()` in Java, and in the CLI `--repository '[]'` for write access and `--read-only-repository '[]'` for read-only.

2. **Allow for running sessions.** The update reaches them, though not at once, and whatever a session already copied from a repository stays with it.

3. **Inspect the other Bundles.** One Bundle granting write access is enough for a session to write, even if another grants read-only access. Count the Bundles that Claude Tag manages, such as a channel's own.

4. **Open claude.ai for access that reads don't show.** Four kinds survive the clearing of both lists and are changed there:
   - A personal account's repositories, which can be write access.
   - A GitHub Enterprise host on a port other than 443, or one set up twice, which can also be write access.
   - A disconnected GitHub organization, which can work and be listed again if reconnected.
   - A repository that the GitHub App stopped reaching, which can work and be listed again if it comes back.

   A single API change touches this hidden access: adding `owner/*` drops access to the unreachable repositories in that GitHub organization.